An IT coordinator at a school district wants staff to type a short command to a Zoom chatbot and get a reply confirming that it is running. She needs to know where that reply is written.

The Zoom Rivet multi-client example, in the rivet-sdk skill of the Zoom plugin in Anthropic's knowledge-work-plugins repository, registers slash commands on `chatbotClient`, an instance of `ChatbotClient`. The call is `chatbotClient.webEventConsumer.onSlashCommand(name, handler)`:

```javascript
chatbotClient.webEventConsumer.onSlashCommand("help", async ({ say }) => {
  await say("Rivet bot ready.");
});
```

The first argument is the command name, here `"help"`. The second is an async handler, which receives an object containing `say` and `payload`. `say` sends the reply, and the example awaits it. The `help` handler needs only `say`. The example's other command, `channels`, destructures `{ say, payload }` because it reads `payload.userId`.